The owner of a small online pottery shop likes the idea of an AI helping in her browser, but she doesn't want it buying supplies or posting a listing without her say, and she wants to choose which sites it touches.

In Claude in Chrome, permissions handle both concerns. Anthropic's August 2025 pilot announcement called them the first line of defense against prompt injection, the hiding of instructions in websites, emails or documents to trick an AI. There are two kinds. Site-level permissions let her grant or revoke Claude's access to specific websites at any time in the Settings. Action confirmations mean that Claude asks before taking high-risk actions like publishing, purchasing or sharing personal data. Anthropic added that even when users opt into the experimental "autonomous mode," Claude still maintains certain safeguards for highly sensitive actions.